**Resolved: Cowork unable to reach files on Windows**

Cowork's inability to reach files on Windows PCs was announced as resolved on 2026-09-14, after Microsoft released a Windows update for it. Claude Desktop itself did not have to be updated; users were told to apply the newest Windows update and then restart. Which update carried the fix depended on the Windows version: Windows 10 21H2 and 22H2 received KB5129236, Windows 11 23H2 received KB5129242, and Windows 11 24H2 and 25H2 received KB5129195.